The design-space-explore skill in Claude for Manufacturing takes five inputs. The base model comes over a live CAD connection to the open Fusion desktop document. The parameters to vary, with their ranges, come from the engineer in conversation. Constraints come from the engineer in conversation and from the trade study definition. Trade study targets and criteria arrive as a document, either the `trade-study-report` definition or a document in M365. Prior variants and results are documents held in M365.